# Timeline: an afternoon consolidating Bundle credentials in C#

Mara wanted fewer credentials in one Bundle. She used the C# SDK with the Claude Tag API, which is in beta for Claude Enterprise organizations.

**13:10.** She updated credential A so that it would match more requests and left the secret out. The response was `400` with `credential_auth_required`:

```text
auth: must include the secret in an update that lets the credential match more requests or changes another field of auth
```

She resent the update with the secret in `Auth`, the C# and Go spelling of `auth`.

**13:25.** The update now failed with `409` `credential_host_in_use`, because a read-only credential in the Bundle covered one of her `allowed_hosts`. She tried deleting that credential and got `credential_read_only`: "the credential is read-only; it is changed in claude.ai". An API update would have failed the same way. Her options were to omit the host or remove it from the read-only credential in claude.ai. She omitted it.

**13:40.** The shorter host list matched credential B's hosts and path prefixes, so she received `409` `credential_already_exists`. Credential A still had its original hosts and paths, as it does after such a refusal.

**13:55.** She read B before changing it, since B could have held someone else's secret, which can't be restored. Its owner agreed to the replacement.

**14:05.** A and B had the same type. She updated B with her secret and settings, passing `null` for each optional field that she didn't use, and then deleted A.

Different types would have forced another route: delete B, which can't be undone, then resend the request, which could still have failed with a different error.